Agent versioning in Claude Managed Agents means that an agent is never edited in place within a version. The agent object, which holds settings such as the model, system prompt and tools, is immutable for any given version number. When an update changes the agent, the result is a new version. In the Anthropic Go SDK such updates go through `client.Beta.Agents.Update` in the beta namespace, and the object it returns reports the new number in its `Version` field.